Structural calculations in an engineering assistant are worked out on Claude Fable 5.2, and the product owner wants another model to write the client summary while still drawing on that reasoning. Which one can?

Preserved thinking decides whether a model can use thinking blocks, the reasoning from earlier turns that the app sends back. Blocks from Claude Fable 5.2 and Claude Mythos 5.2 are read by three models: Claude Fable 5.2, Claude Mythos 5.2, and Claude Opus 5.6. They are not read by Claude Fable 5.1, Mythos 5.1, Opus 5.5, Sonnet 5.6, Sonnet 5.5, or Haiku 5.5.

Claude Opus 5.6 therefore fits: change the model ID and keep sending the whole conversation. Blocks from these two 5.2 models also work only in the account that produced them or a linked one. On a model that can't read them, the API drops them unbilled, with no error.